Beta is the status of client-side fallback everywhere it's offered. The feature, Claude SDK middleware that retries a refused request on developer-listed models, supports seven platforms:

- Claude API
- Amazon Bedrock
- Amazon Bedrock (bedrock-runtime)
- Claude Platform on AWS
- Claude Models on Google Cloud (Anthropic managed)
- Claude Models on Google Cloud (Google managed)
- Microsoft Foundry